`upstream connection failed` and `DNS lookup failed` are messages that the MCP tunnel proxy in Claude Enterprise writes to its log. Both point you toward the path between the proxy and the MCP server that a route names. Run your checks from the proxy's own pod (Helm) or container (Docker Compose). From there, verify the route's host and port, confirm that DNS works, and review any firewall or network policy.